**`ask_claude(query, schema)`**

`ask_claude` is the Python helper in the Claude Cookbook notebook "How to make SQL queries with Claude". It takes a natural language question and a schema string, combines them into one prompt, and sends that prompt as a single user message via `client.messages.create` with `max_tokens=2048`. Its return value is the generated SQL as a string. Here `client` is `Anthropic()` and `MODEL_NAME` is `"claude-opus-5-5"`.

````python
def ask_claude(query, schema):
    prompt = f"""Here is the schema for a database:
{schema}
Given this schema, can you output a SQL query to answer the following question? Only output the SQL query and nothing else. Do not wrap it in a code block.
Question: {query}
"""
    response = client.messages.create(
        model=MODEL_NAME, max_tokens=2048, messages=[{"role": "user", "content": prompt}]
    )
    sql = next(block.text for block in response.content if block.type == "text").strip()
    return sql.removeprefix("```sql").removeprefix("```").removesuffix("```").strip()
````